Staging and production copies of a Java service that writes zoo exhibit captions point at different Google Cloud projects and workspaces. The developer has started a small class that reads each environment variable by hand and then hunts for the machine's Google login.

The Java SDK for Claude Models on Google Cloud (Anthropic managed) already does this. `GoogleCloudBackend.fromEnv()` reads Application Default Credentials, Google's source for the access token, together with these variables:

- Project ID: `ANTHROPIC_GOOGLE_CLOUD_PROJECT`, then `GOOGLE_CLOUD_PROJECT`
- Workspace ID: `ANTHROPIC_GOOGLE_CLOUD_WORKSPACE_ID`
- Location: `ANTHROPIC_GOOGLE_CLOUD_LOCATION`
- Base URL: `ANTHROPIC_GOOGLE_CLOUD_BASE_URL`

Each deployment sets its own project and workspace ID, and the Java code stays the same. Location defaults to `global` and should be left there. An unset base URL is derived from the project, location, and workspace ID.